An operations engineer for an online store's returns assistant watches a dashboard that plots `usage.cache_read_input_tokens` from Claude API responses. After a deploy, the line falls to zero. The release touched prompts, tool definitions and conversation handling, and the chart cannot say which one is to blame.

That limit is expected. When cache diagnostics is not in use, this counter dropping to zero is the sole sign of a prompt cache miss, and it carries no information about what changed in the request. Prompt caching needs the start of the prompt to be byte-for-byte identical to a recent request, so several kinds of change look the same on the chart.

Cache diagnostics supplies the missing detail. The engineer adds a `diagnostics` object to every request, passes the previous response's `id` as `diagnostics.previous_message_id`, and logs the response's `diagnostics` field, which describes the first point of divergence.